The **Sealed Safety Data storage** setting names the destination for Sealed Safety Data in a workspace that uses Enterprise Frontier Safeguards (EFS, beta) on Claude Platform on AWS. That data consists of prompts, responses, and model reasoning, all encrypted in Anthropic's format. Your team has no way to read it, even when it sits in a bucket you own. There is a timing caveat: before your bucket selection takes effect, the data might land in Anthropic-managed storage. Neither a new workspace nor a Legacy Zero Data Retention (ZDR) arrangement rules that out.